**Service logs for a self-hosted Agent Proxy**

Service logs are Anthropic's logs of the calls a self-hosted Agent Proxy makes. They apply to claude.ai/code sessions and to Claude Tag sessions in Slack alike. Logged details include the time, status, user agent, connecting network address, in some cases the destination, and organization, environment, session, and account IDs. Anthropic can keep a copy in its analytics systems. An organization's data retention period does not apply to service logs.